**Troubleshooting: "You've reached your rate limit, please try again later." in Xcode**

**Symptom**

While using Claude in Xcode, the integration of Claude Sonnet 4 in Xcode 26, you see this message:

"You've reached your rate limit, please try again later."

**Cause**

You have reached one of your Claude usage limits. Two kinds apply: the limits with a five-hour reset period, and your weekly usage limits. The same message appears for either one, so its wording does not tell you which limit you hit.

**Why it can appear after little work in Xcode**

Xcode has no separate allowance. Claude usage limits are shared across all platforms, which means that your chats with Claude and your coding work in Xcode draw from a single set of limits. If you spent the morning in long chats with Claude and then opened Xcode, the chats have already used part of what is available for that five-hour period.

The weekly limits work the same way. Coding in Xcode counts towards them, and so does chatting with Claude. Steady use of both over several days adds up against one weekly total.

**What to do**

- Try again later, as the message says.
- Review your Claude use on every platform, not only in Xcode, when working out what consumed the limit.
- If the message persists after the five-hour reset period has passed, consider your weekly usage limits as the cause.
- Do not expect fresh capacity from moving to a chat with Claude, because that chat draws from the same limits as Xcode.